**Which Java SDK release brought Claude Opus 4.5 and Computer Use v5**

Effort, Autocompaction, Computer Use v5 and the advanced tool use features all entered Anthropic's Java SDK together, and support for the Claude Opus 4.5 model came in with them. A developer tracing any of these five items through the history of anthropic-sdk-java ends up at the release of 2026-01-29, which was numbered 2.12.0.